Acting like a colleague rather than a chatbot is the goal that one Claude marketplace listing sets for Claude. To get there, the listing says, Claude learns who the user's people are, what their projects are, and which terminology they use. The listing making this claim belongs to the Productivity plugin.